Helping readers scan a Slack announcement is the reason for adding emoji, provided they are relevant and used sparingly. A date might carry `:calendar:`, an action item `:point_right:`, and the announcement itself `:mega:`. Those three pairings are the examples supplied by `draft-announcement`, the announcement-drafting command of the partner-built Slack plugin in the anthropics/knowledge-work-plugins repository on GitHub.